**Glossary: transport and diagnostics names in the Anthropic Python SDK**

These entries cover the names that appear when a Python client for the Claude API needs custom networking. They apply to `anthropic` 1.0 and later.

**`httpx2`.** The HTTP library underneath the SDK since 1.0. Its raw `httpx2.Client` class is not the object to hand to the SDK.

**`httpx`.** A different package with a similar name. Never give the SDK a client from it, because its objects are rejected or fail at request time.

**`http_client`.** The constructor argument that supplies a custom HTTP client.

**`DefaultHttpxClient` and `DefaultAsyncHttpxClient`.** The SDK's own client classes for `http_client`. Using them in place of a raw client keeps the SDK's default timeouts and connection limits intact.

**`proxy`.** An argument of `DefaultHttpxClient` that holds the proxy URL.

**`base_url`.** An argument of `Anthropic` that holds the address of the server to call.

**`ANTHROPIC_LOG`.** An environment variable that enables SDK logging when set to `debug` or `info`. Output flows through Python's standard `logging` module.

A single constructor call can use four of these names together:

```python
from anthropic import Anthropic, DefaultHttpxClient

client = Anthropic(
    base_url="http://my.test.server.example.com:8083",
    http_client=DefaultHttpxClient(proxy="http://my.test.proxy.example.com"),
)
```

The nesting shows ownership. The endpoint belongs to the outer `Anthropic` call, and the proxy belongs to the inner HTTP client. Logging appears nowhere in this code; start the process with `ANTHROPIC_LOG=info` or `ANTHROPIC_LOG=debug` to see the SDK's log records while trying out the setup.